**Finding key replacements and uncommon changes before an upgrade**

Some security fixes in self-hosted Claude Managed Agents call for replacing keys, and an operator moving across several releases needs to find them. They're recorded release by release along with other less common changes, so review all the entries newer than your current version. The place to look is `CHANGELOG.md` inside the new archive. Don't follow that file's upgrade procedure, because Anthropic's published procedure for upgrading replaces it.